Each organization on Claude Managed Agents may make 300 creates and 1,200 reads per minute. For cleanup, the launch-your-agent skill recommends that sessions be archived once you are done with them and that none be left in the `running` status. To see what a run consumed, call `GET /v1/sessions/:id`: the token counts (input, output, cache), the `active_seconds` and the whole-cent `list_cost` all appear under the session's `usage`.